**Where's the monthly cap setting for a workspace?**

*Need a monthly spending ceiling on our staging workspace. Which page?*

Use the Spend limits page in the Claude Console:

1. Open `platform.claude.com/spending/spend-limits`.
2. Under **Workspace limits**, pick your staging workspace from the dropdown menu.
3. Next to **Monthly spend limit**, click **Set limit** or **Adjust limit**.

A workspace spend limit caps what that workspace spends in a month. It can keep staging below your organization's limit but can't lift that limit.

One platform exception applies: on Claude Models on Google Cloud (Anthropic managed) and on Claude Platform on AWS, spend limits are not available for the default workspace, which is the built-in workspace that every organization has.